Looking up an unfamiliar `svac_...` ID among an organization's own service accounts may turn up nothing, even though the beta Usage and Cost Analytics API on Claude Platform shows it as an `actor` consuming tokens. One explanation is that Anthropic manages the account: it receives the attribution for token usage from some Claude Managed Agents sessions. Such usage reports a `null` `api_key_id`, and the account stays outside the list of service accounts the organization created.